**A fixed token looks like the quickest way to get Claude Desktop on 3P talking to Bedrock. Is there a field for that, and is it the recommended route?**

There is a field, but it isn't the preferred option. The string key `inferenceBedrockBearerToken`, labeled "AWS bearer token" and available since version 1.2581.0, holds a static bearer token for inference. For providers that support profile or helper-script credentials, prefer those over the static token.

You also can't configure it in the Admin Console, where the key is not available. It can be set in an MDM profile or the local configuration file, or returned from a bootstrap server.